Retirement of Claude Opus 4.8 is set for "not sooner than May 28, 2027". The wording gives an earliest possible date and does not fix the day on which the model is withdrawn. Claude Opus 4.8 is a legacy model that is still available, and the date falls one year after its release on May 28, 2026.